A developer building a chat alert wants a message whenever someone's tidying in Claude places a folder under one that is shared company-wide.

The Compliance API feed (`GET /v1/compliance/activities`) offers `organization_sharing_change` on `claude_artifact_folder_moved` activities. It compares the highest access level that any folder containing the moved folder, directly or through other folders, gave the whole organization before and after the move:

- `gained`: none before, some after
- `lost`: some before, none after
- `raised` or `lowered`: higher or lower afterward
- `unchanged`: the same, or none gave any
- `unspecified`: also listed

His alert fires on `gained` and `raised`. The value follows the sharing saved on those folders, which can differ from who can open them, for example while sharing with the whole organization is turned off. The moved folder's own sharing is not compared, and the field is absent when it could not be determined.